**I'm new to plugin skills and have my folders set up. My understanding is that I build the supporting files first and throw out any folders I don't use. Is that the idea?**

Yes. The skill-development skill in the plugin-dev plugin for Claude Code says to begin implementation with the reusable resources identified during planning: the `scripts/`, `references/` and `assets/` files. This may require user input. For a `brand-guidelines` skill, for example, the user may need to provide brand assets or templates to store in `assets/`, or documentation to store in `references/`.

On cleanup, it says to delete any example files and directories the skill does not need, and to create only the directories actually needed (references/, examples/, scripts/).